Step 4 of the `rfq-to-quote` skill in Claude for Manufacturing drafts the open questions back to the customer as sendable email text. The questions include a drawing with no revision and any change that the customer says is pending. The step ends at Gate 1, the first of the skill's four approval gates, where the estimator sends the questions. The skill itself sends nothing to the customer.